Twenty-one columns form the default table for buy-side contract diligence in Anthropic's claude-for-legal tabular-review skill. Basics come from `counterparty`, `agreement_type`, `effective_date` and `term`. Renewal and exit come from `auto_renewal`, `termination_for_convenience` and `termination_notice`, while `change_of_control` and `assignment` deal with a change of control of the target and its right to assign. Commercial limits appear in `exclusivity`, `most_favored_nation` and `minimum_commitments`; risk in `liability_cap`, `indemnification` and `insurance_requirements`; disputes in `governing_law` and `dispute_resolution`. The last four are `ip_ownership`, `confidentiality_term`, `audit_rights` and `notices`. Together they are the schema named "M&A Diligence — Standard".